**Q: I heard we can take one of Anthropic's Claude plugins and modify it to use our own playbook. Is that allowed?**

Yes. Anthropic-built plugins are open source, so a firm can install them as shipped or fork them, meaning make its own copy to change. Anthropic's guide for the legal industry says firms can fork to swap in their own playbooks and add approval workflows.

A plugin bundles skills, subagents and connectors into a single installable package for a practice area. The open-source statement is made about the plugins Anthropic builds. The guide describes partner plugins separately, as bringing specialized data and provider-built skills into Claude.